**Pyright LSP: a Python type checker inside Claude Code**

Pyright is Microsoft's static type checker for Python, described in the Claude marketplace as high-performance. The marketplace lists a plugin named Pyright LSP that integrates this checker into Claude Code. The plugin's one-line description reads "Python language server (Pyright) for type checking and code intelligence."

The word "static" refers to how the checking is done. Pyright analyzes the types in a program without runtime execution, so the code does not have to be run for the analysis to take place. This is the first of four key features that the listing names for the plugin:

1. Static type analysis without runtime execution.
2. Real-time detection and reporting of type errors.
3. Code diagnostics and quality feedback.
4. Type inference for unannotated code, meaning code that carries no type annotations.

Two kinds of file are supported: Python files ending in `.py` and stub files ending in `.pyi`. The listing summarizes what the plugin provides as real-time type checking, error detection and code intelligence, and it says that this applies to Python projects of any size.

Scale is also the subject of a separate claim about the underlying tool. According to the listing, Pyright is designed for performance and can efficiently analyze large Python codebases.